**I need to parse the Workflow output in my logs. How are results and verdicts laid out, and where do the verdicts come from?**

Anthropic's Python orchestration mode example for the Claude API runs two waves. After all first-wave subagents finish, `verify_prompt_for(task, result)` builds one verification prompt per result. Those prompts pass through the same thread pool and the same `run_one` function, which consults the journal (a local cache keyed by prompt hash):

```python
verdicts = list(pool.map(run_one, verify_prompts))
```

The orchestrator receives pairs numbered from 1:

```
[agent 1: <task>]
<result>

[verify 1]
<verdict>
```

Every result is followed directly by its own verdict, whether confirmed or refuted, so the orchestrator can weigh the two together. If subtasks were dropped for exceeding the cap, a note precedes the first pair.